**`read_write` memory stores and prompt injection**

`read_write` access on a Claude Managed Agents memory store carries a security warning: combined with untrusted input, it lets prompt injection poison the memory that future sessions will read. A memory store is a collection of text documents that persists across sessions, and reference material in one should be attached as `read_only`. Stores support five management operations: retrieve, update, list, archive and delete. Archiving is one-way and leaves the store read-only.